A shipping broker's assistant combines desktop control with many in-house tools. While converting its configuration to `computer_toolset_20260801`, the computer use toolset on the Claude API, the developer copies across every option from the old tool definition, including `defer_loading` at the top level. He also considers setting it on only the rarely used actions.

Neither approach fits the toolset. On a `computer_toolset_20260801` entry, `defer_loading` is moved off the entry and into the `configs` object, where settings for individual member tools such as `zoom` are placed. The value must be identical on every enabled member, so giving `left_click` one value and `screenshot` another is ruled out. Client toolset entries also lack support for certain other options, and any of those found in the old definition are removed as part of the same migration.